**Q: Can my own app serve local folders over Remote Control, and get the numbers that `/stats` shows? TypeScript Agent SDK.**

There is an alpha function for each job in the TypeScript Agent SDK.

`loadRemoteControlHost()` returns functions for serving local folders over Remote Control from your application. Note that its result is a set of functions that your code then uses.

`readUsageStats()` counts sessions, messages and tokens from local transcripts, the way Claude Code's `/stats` command does.

Check your installed version of `@anthropic-ai/claude-agent-sdk` first, because `loadRemoteControlHost()` and `readUsageStats()` both require Agent SDK v0.3.354 or later. The SDK version tracks the Claude Code version it bundles, with matching patch numbers.